# Review comments: a rollout plan for Claude Desktop on 3P

The draft plan for Claude Desktop on third-party (3P) reads:

```text
Devices: macOS 13 laptops, Windows 11 Arm64 laptops, Debian 12 workstations
App version: Claude Desktop 19.9903.0
Task disk: workspaceVmDiskSizeGB, 150 GB
Plugins: include hooks written for Bash
Devices without virtualization: users run tasks anyway
```

**Devices.** macOS 13 is too old. Running tasks with all their tools needs macOS 14 (Sonoma) or later on Apple silicon or Intel (x64), using a `.dmg` or `.pkg`. Windows 11 on Arm64 qualifies: the floor is Windows 10 build 19041 (version 2004) on x64 or Arm64, using the `.msix`. Debian 12 or later qualifies, as does Ubuntu 22.04 or later, on x64 or Arm64 with the `.deb`, but Linux support is in beta.

**Task disk.** The setting sizes each user's disk for task working files and exists from 19.9903.0, but before 19.28495.0, and on a Claude apps gateway, the key is `coworkVmDiskSizeGB`. The value is also out of range: it runs from the 10 GB default to 100 GB. Add any increase to the recommended free disk space.

**Plugins.** On Windows, a hook command written for Bash needs Git for Windows on the device. The same applies to hooks in Claude Code managed settings.

**Devices without virtualization.** Tasks use a virtual machine on the device, and support for running them without it arrives in 20.3155.0, later than the planned version. Even then, Claude can't run shell commands in those tasks or create Word, Excel, PowerPoint or PDF files. It produces Markdown, HTML or CSV instead.